The strings `"application/pdf"` and `"base64"` do not have to be typed out when a C# program sends an encoded PDF to the Claude API. The SDK assigns the first to `MediaType` and the second to `Type` automatically, leaving the developer to provide only the encoded content. The class with this behavior is `Base64PdfSource`, and its initializer is a single assignment:

```csharp
var source = new Base64PdfSource { Data = base64String };
```